By default a single response lists up to 20 requests for a directory connector, and the page size can be set anywhere from 1 to 100 with `limit`. To fetch the following page, a client takes the `next_page` value (a string or null) from one response and sends it as the opaque `page` cursor in the next request. This is how paging works on List Connector Request Requesters in the Claude API's beta Connectors API, which Claude Enterprise organizations can use unless HIPAA readiness is enabled.